**Which single event should flip my UI to "paused for budget"?**

*I only want one trigger. Claude Managed Agents, reading the session's SSE stream.*

Use `session.status_idle` with `stop_reason: budget_reached`. It is the session-level idle event and the last of the three events that make up a budget pause, so the other two have already arrived by the time you see it. The event directly before it is always `session.usage`, a snapshot of cumulative usage and tracked list cost, which gives your banner a figure to show. Check the stop reason and not only the event type, because `session.status_idle` also carries other reasons such as `requires_action`. That one appears when a thread waits on a tool ask while another is paused at the cap.